Fast mode pricing on the Claude API applies to Messages API requests that set `speed: "fast"`. Claude Fable 5.2 costs $16 USD per million input tokens and $80 USD per million output tokens in fast mode. Claude Mythos 5.2, available only to organizations verified through Anthropic's verification programs, costs the same. Claude Opus 5.5 in fast mode costs $8 USD and $40 USD.